Ravi runs site-building jobs from a terminal and only wants a plain trail of which steps were planned and when their status changed.

With the TypeScript Claude Agent SDK, he reads the `TaskCreate` and `TaskUpdate` tool calls from assistant messages. The `env` setting opts in models that lack these task-tracking tools by default, which are all but Claude Opus 4.7, Claude Sonnet 4.6, Claude Haiku 4.5 and earlier.

```typescript
import { query } from "@anthropic-ai/claude-agent-sdk";

try {
  for await (const message of query({
    prompt: "Create a static website and track progress with todos",
    options: { maxTurns: 15, permissionMode: "acceptEdits", env: { ...process.env, CLAUDE_CODE_ENABLE_TODO_TOOLS: "1" } },
  })) {
    if (message.type !== "assistant") continue;
    for (const block of message.message.content) {
      if (block.type !== "tool_use") continue;
      if (block.name === "TaskCreate") {
        const input = block.input as { subject: string };
        console.log(`+ ${input.subject}`);
      } else if (block.name === "TaskUpdate") {
        const input = block.input as { taskId?: string; id?: string; task_id?: string; status?: string };
        const taskId = input.taskId ?? input.id ?? input.task_id;
        if (taskId && input.status) console.log(`  ${taskId} -> ${input.status}`);
      }
    }
  }
} catch (error) {
  console.log(`Session ended with an error: ${error}`);
}
```

The `+` lines omit the assigned task IDs, so updates can't be matched to their creates unless Ravi captures the IDs separately.